A Compliance Access Key or an Admin API key that can read the Activity Feed is what you use to read Access Transparency events, the records of someone at Anthropic viewing your data. Set up the Compliance API, create one of the two keys, and then read `anthropic_access` events from your Activity Feed. These steps don't apply to Claude Platform on AWS, where requests are signed with AWS credentials.